`GET /v1/files/{file_id}`, the metadata endpoint of the Claude Files API, keeps working for up to 30 days after a file expires and shows an `expires_at` expiration timestamp in the past. During that window the expired file also continues to appear in list responses. To filter such files out, compare `expires_at` to the current time. Calling `DELETE /v1/files/{file_id}` on an expired file removes its metadata immediately.